An action that pauses for a user's approval, or doesn't run at all, is the expected result in Claude Desktop on 3P with Amazon Bedrock when the action requires a safety review in Auto mode and nobody supplies one after February 16, 2027. Sessions reviewed by the model provider see no change. The cause is the end, on that date, of Claude Code's built-in safety check.